Orchard managers ask a harvest-timing app when to pick each block of trees. The backend calls Claude Opus 4.5 through Claude Models on Google Cloud (Google managed), and its configuration has pointed at one regional address since launch. The developer wonders whether that address can stay when the app moves to Claude Opus 5.6.

It needs to change. On Claude Models on Google Cloud (Google managed), Claude Opus 5.6 is called through a global endpoint or a multi-region endpoint, so the developer picks one of those two. This migration step applies to code coming from Claude Opus 4.6, Claude Opus 4.5, or Claude Opus 4.1.

Two general steps accompany it. The developer confirms that the platform offers Claude Opus 5.6 before updating the model ID, and meets the model's data retention requirement, which covers anyone using a cloud platform.